On her Windows workstation, build engineer Tamar avoided updating Claude Code during the workday. An update had once killed a long build that was running unattended, and she had to start it again from the beginning.

Claude Code 2.1.196 (June 29, 2026) improved the reliability of background sessions for this situation. Long-running commands and workflows were made to survive the session's process being stopped, restarted or updated. Windows was included: background shells there were handed off instead of being killed.

A second improvement covered background agents. Workers killed by a daemon restart were automatically resumed from where they left off the next time the agents view opened. The resume was tied to that moment, so after a daemon restart Tamar opens the view to get her workers going again:

```bash
claude agents
```